**I've seen coworkers type `@claude babysit`, `@claude watch` and `@claude steward` on GitHub pull requests. Are those different features? I'm new and can't keep them straight.**

They all control PR Steward, the agent that works on GitHub pull requests. Put the command at the start of a top-level comment on an open pull request.

| Comment | Effect |
| :- | :- |
| `@claude steward` | Starts PR Steward |
| `@claude steward stop` or `@claude unwatch` | Stops PR Steward |
| `@claude babysit`, `@claude watch` | Other spellings of the start command |
| `@claude babysit stop`, `@claude watch stop` | Other spellings of the stop command |

There is also `@claude stop`, which stops PR Steward and should be the whole comment. Starting or stopping by comment requires write access to the repository.